Arjun runs long code-migration sessions through an agent and keeps a transcript for his team. He wants a marker in that transcript at the point where the conversation history got condensed, and so far he has been guessing from message counts.

The Claude Agent SDK reports this directly with a compact boundary message, which indicates when conversation history was compacted. Its form depends on the language. The TypeScript SDK has a dedicated type for it, `SDKCompactBoundaryMessage`. In the Python SDK it arrives as a `SystemMessage` whose subtype is `"compact_boundary"`, so Python code should look at the subtype, because `SystemMessage` is also used for session initialization.

Arjun doesn't need partial message streaming for this. The compact boundary message is among the types the SDK yields without partial messages enabled, next to `SystemMessage`, `AssistantMessage` and `ResultMessage`.